Opening a Claude project to colleagues, whether to the whole organization or to invited members only, requires a Team or Enterprise plan. These controls are known as project visibility and sharing. Because an organization can turn public projects off, the choice to let everyone in the organization view and use a project applies where public projects remain enabled.